`${CLAUDE_PLUGIN_ROOT}/providers/` is the directory that the estate-and-tax-brief skill, in Anthropic's Claude for Financial Advisors plugin, tells Claude to list when an advisor asks to see what stands behind a citation. If it holds a folder named for the cited system, Claude is to read every file in that folder and follow what it says about showing a cited source. With no such folder, or no such guidance in it, Claude is to say it can't open the cited material from there and give the citation and link as the brief carries them.